**The terminal tool still answers**

Ten minutes after logging a robotics intern out of everything, a developer at a drone-mapping company sees that Claude Code on the intern's machine hasn't yet asked for a new login.

The beta Claude Enterprise Admin API endpoint `POST /v1/organizations/users/{user_id}/sign_out` (scope `write:members`) ends OAuth tokens, the credentials that apps hold after a person signs in, when they were issued for the calling organization. It doesn't matter whether Claude Code or a third-party app holds them, and the app must sign in again. Such a token almost always fails immediately, and one hour is the upper bound, so she should check again after an hour.

If access persists, the token may have a different scope. OAuth tokens are the only part of the sign-out that is limited to one organization. Tokens for other organizations survive, and so do tokens issued to the person's account, which this request can't end.